A facilities coordinator is moving her company's office to a new building, and every week four colleagues email her asking where things stand. She wants one page she can hand them instead of rewriting the same update.

Project Artifact, a plugin in the Claude plugin marketplace, generates a polished status page divided into tabs and publishes it as a claude.ai artifact, meaning a page hosted on claude.ai that can be shared. The publishing goes through the built-in Artifact tool. A new page is private by default, so she can read it over first. When she is satisfied with it, she shares it with her teammates from the claude.ai viewer, and her colleagues read the status there.